`read:compliance_activities` and `read:compliance_org_data` are Compliance Access Key scopes that each cover one half of Security posture data in the Compliance API. The first lets a key read Security posture activities, the record of attestation changes, from the Activity Feed. The second lets a key call the endpoint that returns current control results. A third scope, `read:org_audit`, is accepted in place of either one, so a key that holds it can both read the feed and call the endpoint.